To authenticate GitLab CI jobs to Google Cloud with no stored keys, a team has the jobs impersonate a service account through Workload Identity Federation (WIF). Three APIs get enabled first: IAM Credentials, STS and Google Cloud's Agent Platform. The team then builds a Workload Identity Pool and provider for GitLab OIDC, creates a dedicated service account carrying Agent Platform roles, and allows the WIF principal to impersonate that account. Claude Code GitLab CI/CD, in beta, requires this setup to run on Google Cloud's Agent Platform.